Handing a working Claude Science pipeline to teammates takes four steps and a Team or Enterprise plan. First, have Claude package the pipeline from the analysis chat, with scripts, package versions, and quality control thresholds in and data and keys out. Second, select **Save skill** on the returned `.skill` file. Third, try it on a familiar dataset in a new chat. Fourth, choose **Share** from its menu in your skills (claude.ai/customize/skills/yours) and add people. The result is a shared skill.